**Workspace ID: header on AWS, path on Google Cloud**

*I have a working script that updates our Managed Agents deployment on Claude Platform on AWS, and I'm porting it to Google Cloud. I figured the workspace ID is a header everywhere. True?*

The two platforms place it differently for the beta Update Deployment call. On Claude Platform on AWS, the workspace ID goes in a header:

```bash
-H "anthropic-workspace-id: $ANTHROPIC_AWS_WORKSPACE_ID"
```

On Google Cloud (Anthropic managed), it goes in the URL path, as the `workspaces/$ANTHROPIC_GOOGLE_CLOUD_WORKSPACE_ID` segment:

```
https://claude.googleapis.com/v1/projects/$ANTHROPIC_GOOGLE_CLOUD_PROJECT/locations/global/workspaces/$ANTHROPIC_GOOGLE_CLOUD_WORKSPACE_ID/invoke/v1/deployments/$DEPLOYMENT_ID
```

When porting, build the workspace into the URL, between `locations/global` and `/invoke`. Authentication changes too: SigV4 signing on AWS becomes a bearer token from `gcloud auth application-default print-access-token` on Google Cloud.